Kwame alerts on Claude Code tool failures by matching error text in traces. After a teammate turned on more detailed telemetry, his alert for missing files stopped firing, because short codes had turned into whole sentences.

In Claude Code's OpenTelemetry traces (beta), the `claude_code.tool.execution` span reports `success` as `true` or `false`. On failure, `error` normally holds a category such as `Error:ENOENT` or `ShellError`, but it holds the full error message instead when `OTEL_LOG_TOOL_DETAILS` is set. That switch broke his match.

The steadier field is `error_class`, available on Claude Code v2.1.268 or later. It keeps the category even when `error` carries the full message, written in identifier form: any character other than a letter, digit or underscore becomes `_`. Kwame should alert on `error_class` equal to `Error_ENOENT`, and read `error` for the detail.